**If I send Claude Opus 4.6 a 900k-token prompt, does a long-context surcharge kick in?**

No. Claude Opus 4.6 bills a 900k-token request at the same per-token rate as a 9k-token request. The total grows with the token count, but the rate stays the same.

This holds for Claude 4.6 and later models, with Claude Haiku 5.5 as the exception, and for Claude Mythos Preview. They include the full 1M token context window (the span of tokens the model can work with in a request) at standard pricing. Discounts survive at that size too: prompt caching, which reuses previously processed prompt content, and batch processing, which runs requests asynchronously through the Batch API, both apply at their standard rates across the whole window.